A pottery studio lets an agent book kiln time through a function in the studio's own system, with the owner signing off on each booking. The owner taps Approve, yet the kiln calendar never changes and the agent keeps waiting.

In Claude Managed Agents (beta), that function is a custom tool, which your code runs. When an `agent.custom_tool_use` event has `evaluated_permission` set to `ask` (`evaluatedPermission` in Java and PHP, `EvaluatedPermission` in C# and Go), you approve it with the standard `user.tool_confirmation` event. Approval doesn't complete the call. Your client then runs the tool and returns a `user.custom_tool_result`. In Python, with `call_tool` as your own function:

```python
client.beta.sessions.events.send(
    session.id,
    events=[
        {"type": "user.tool_confirmation", "tool_use_id": event.id, "result": "allow"},
    ],
)
client.beta.sessions.events.send(
    session.id,
    events=[
        {
            "type": "user.custom_tool_result",
            "custom_tool_use_id": event.id,
            "content": [{"type": "text", "text": call_tool(event.name, event.input)}],
        },
    ],
)
```

The studio's app was sending only the first event.